**Peer-to-peer shared skills in a Claude organization**

A peer-to-peer shared skill is a skill that one user passes to specific colleagues in a Claude Team or Enterprise organization. Any user can do this, provided the organization's **Skill sharing** toggle is enabled, and no owner has to approve it. The recipient finds the skill in the "Shared with you" section of their skills list. Recipients may either disable the skill or delete it. They can't edit its contents, because shared skills are view-only.